When a repository mounted in a Claude Managed Agents session needs a new GitHub token, the token can be replaced on the existing session. Go code first looks up the resource ID, passes it right after the context, and puts the session ID and the new token in the params struct. The method that applies the change is `client.Beta.Sessions.Resources.Update`, with params of type `anthropic.BetaSessionResourceUpdateParams`.

```go
listed, err := client.Beta.Sessions.Resources.List(ctx, session.ID, anthropic.BetaSessionResourceListParams{})
if err != nil {
    panic(err)
}
_, err = client.Beta.Sessions.Resources.Update(ctx, listed.Data[0].ID, anthropic.BetaSessionResourceUpdateParams{
    SessionID:          session.ID,
    AuthorizationToken: "ghp_your_new_github_token",
})
```